**Q: My understanding is that signing a user out through the Claude platform's beta Users API also kicks them out of the organization. Is that correct?**

No, it doesn't. Sign Out User signs a member out of Claude everywhere without removing them from the organization:

```
POST /v1/organizations/users/{user_id}/sign_out
```

After this call the person is still a member. Ending membership is the job of a different endpoint in the beta organization Users API, Remove User, which is `DELETE /v1/organizations/users/{user_id}`. The two actions are separate: Sign Out User ends the member's access sessions across Claude while their membership stays, and Remove User takes the member out of the organization.